**Questions and answers: keeping a Claude Enterprise plugin inventory**

*What counts as a plugin?* In the Plugins API, it is a package that extends Claude for an organization's members, built from skills, commands, agents, hooks, MCP servers and CLIs in whatever combination its author needs.

*Is a plugin's name unique across the organization?* The rule is narrower: a name is unique within its marketplace, the container of plugins that holds it. An organization owns its marketplaces, and members can keep personal ones too, so record each plugin's `id` and `marketplace_id` along with its name.

*Can a version's files change after they are recorded?* No. A version is immutable, and each upload adds a new one. That holds whether it arrives through the API, through claude.ai or through a Git synchronization.

*Which version should the inventory list?* Record both pointers. `served_version_id` tells which version members are served, and `latest_version_id` tells which is newest. They can differ, as when a plugin is pinned to an earlier version while a newer one is stored.

*Do a member's plugins drop out when the member leaves?* They do not. Removal from the organization leaves them in the inventory under the member's `user_id`, and filtering by `owner_user_id` still returns them. An administrator can therefore review a former member's content and remove it.

*Does deleting the account clear them?* Not reliably. The plugins can stay listed after the account is deleted, so plan an explicit removal with `DELETE /v1/organizations/plugins/{plugin_id}`, which works for a member-owned plugin whose marketplace is `manual`.